**Q: Batch created in Python. How do I get the answers back?**

Retrieve the batch and print its `request_counts`, which counts how many requests ended each way. Then loop over the Batch API results and keep only the ones that succeeded:

```python
batch = client.messages.batches.retrieve(batch.id)
print(batch.request_counts)

answers = {}
for result in client.messages.batches.results(batch.id):
    if result.result.type == "succeeded":
        answers[result.custom_id] = result.result.message
```

The answers are stored by `custom_id`, the unique label you gave each request, because results can arrive in any order. The check for `"succeeded"` matters because not every request has an answer: a batch not done within 24 hours expires, and an expired request has none.